A theatre's stage-crew app has an agent that asked for two things at once: reserving a rehearsal room and paging the lighting technician through the app's own pager tool. The stage manager tapped "OK", the app sent a single reply, and nobody was paged.

Two rules of Claude Managed Agents apply. Every pending tool-use event with `evaluated_permission === 'ask'` needs its own `user.tool_confirmation`, sent through `client.beta.sessions.events.send()`. And allowing a custom tool's call (an `agent.custom_tool_use` event) does not execute it; the client still runs that tool. In TypeScript, with `pending` and `runCustomTool()` written by the developer:

```ts
for (const event of pending) {
  await client.beta.sessions.events.send(session.id, {
    events: [{ type: 'user.tool_confirmation', tool_use_id: event.id, result: 'allow' }],
  })
  if (event.type === 'agent.custom_tool_use') await runCustomTool(event)
}
```

The pager's outcome goes back to the session as a `user.custom_tool_result` event.